A mistyped JWKS URL is best discovered while no issuer, service account or federation rule exists yet. The JWKS holds the public keys Anthropic uses to check token signatures, so Anthropic has to be able to fetch it and parse it. During Workload Identity Federation setup for the Claude API, an optional dry run tests exactly that against the URLs you supplied. To run it, select **Verify issuer** in the Claude Console's Connect workload wizard.